The Google Cloud project behind an Enterprise Frontier Safeguards (EFS, beta) platform carries requests to Claude models on Google Cloud (Google managed) for the platform's end customers, meaning the company's own customers. It should be reserved for end customers with EFS and have no production traffic. The reason for avoiding a project that is already in production is practical: while EFS setup is in progress, that project's requests can be refused.